A week before his Florida exam, Andre knows two versions of several rules, one national and one local. His fear is applying the wrong version under time pressure.

The `bar-prep-questions` skill in the Law Student plugin of Anthropic's claude-for-legal repository teaches a default for each portion of the exam. On the MBE and MEE, two parts of the traditional Uniform Bar Exam (UBE), the default answer is the UBE or majority rule unless the question says to apply state law. On a state-specific essay day, the default is the jurisdiction's own rule. The skill's examples of such days are California's essay subjects, the NY Law Exam and the Florida state essay.

Since a question can override the default, the skill's advice is "Check the call of the question." For Andre, that means the majority rule on the MBE unless told otherwise, and Florida's rule on the state essay.